The social-content-engine skill's worked example, in Anthropic's small-business plugin, states Canva's rate limit as 100 requests a minute. It paces design generation by handling one content calendar row at a time and pausing 30 seconds between rows. For the sample business Okonkwo Mechanical, with six Canva rows and about 90 API calls, Claude tells the owner that the batch takes about 2 minutes at this pace.